**Skill, command, subagent or workflow? Choosing a Claude Code plugin component**

Four component types in a Claude Code plugin carry work for Claude to do. The choice depends on how the work starts and who performs it.

*Choose a skill when instructions should load on a matching request.* A skill is a `SKILL.md` file in its own directory under `skills/`. Claude reads the `description` of every skill, and when the user's request matches one, it loads those instructions and follows them. The user can also trigger the skill by name: a `review` skill in `my-plugin` runs as `/my-plugin:review`.

*Keep a command only if you already have one.* A command is one Markdown file in `commands/` that the user runs by name, such as `/my-plugin:about`, and it accepts the same frontmatter as a skill. This is the older format. A skill is run by name in the same way and can also hold supporting files in its directory, so anything new belongs in `skills/`.

*Choose a subagent when the task should go to a separate assistant.* A subagent has its own instructions and its own context window; Claude delegates a task to it and gets a result back. Each Markdown file under `agents/` defines one. The frontmatter gives its name and says when to use it, and the body serves as its system prompt.

*Choose a workflow when several subagents need coordinating.* Workflows are `.js` files in `workflows/`. Each opens with an `export const meta = { name, description }` block, followed by a script body that orchestrates the subagents, for example through `agent()` and `pipeline()`. One named `audit-routes` in `my-plugin` runs as `/my-plugin:audit-routes`.